**Q: We're starting an integration that sets up Zoom Phone call queues. What are the basic operations for the queues themselves?**

Five operations cover the queues themselves. On the collection path `/phone/call_queues`, GET lists call queues (`listCallQueues`) and POST creates one (`createCallQueue`). On `/phone/call_queues/{callQueueId}`, GET returns a queue's details (`getACallQueue`), PATCH updates those details (`updateCallQueue`), and DELETE deletes the queue (`deleteACallQueue`).

These five are part of the Call Queues tag of the Zoom Phone API, which has 17 operations in total according to the Phone API reference in the partner-built Zoom plugin of Anthropic's knowledge-work-plugins repository. The other operations in the tag deal with members, phone numbers, policies, recordings and analytics.